A logistics developer named Tomasz built a shipment tracker as an MCP App, an interactive interface rendered inside a Claude conversation. On his laptop it loads map images and calls his company's server without trouble. Inside Claude, every one of those outside requests is blocked.

That is the default behavior. Claude's content security policy blocks all external origins for an MCP App until they are declared. The declaration is made per `ui://` resource: each one lists the origins it needs in `_meta.ui.csp`.

Placement matters too. Tomasz should put `_meta.ui.csp` on the content item that his `resources/read` handler returns, alongside the rest of that resource's `_meta.ui`. If his server exposes several `ui://` resources, each of them declares the origins that it needs.